**Q: I keep seeing "Peec AI" mentioned alongside Claude. What is it, and where would I find it?**

Peec AI is a plugin listed in the Claude marketplace on claude.com. Its listing page carries an "Add to Claude" button, which is how the plugin is added to Claude. The listing sums up the plugin in one line: "Analyze your brand's visibility across LLMs." LLMs here means large language models, so the plugin's stated purpose is to examine how visible a brand is across those models. The longer description on the same listing frames this as monitoring and analyzing a brand's visibility across AI search engines.